To apply **Archive** to an MCP tunnel in the Claude Console, follow this sequence:

1. Open the MCP tunnels page.
2. In the sidebar workspace picker, choose the workspace that holds the tunnel.
3. Open the row menu for that tunnel.
4. Select **Archive**.

The action requires the admin role in your organization and is permanent. MCP tunnels route traffic to MCP servers in a private network, and on Claude Platform they are a research preview that you request access to.